A request to Claude Haiku 5.5 can be declined by the safety classifiers that the model runs, and no server-side fallback steps in when that happens. Applications migrating from an earlier Haiku model therefore need their own branch for this outcome. On the Messages API, that branch tests the response's `stop_reason` field for the value `"refusal"`.